Binding to 127.0.0.1 is not an authentication boundary for local Model Context Protocol (MCP) components that listen on a port. Such components include bridges to remote servers, development tools and locally hosted HTTP servers. They are reachable by other local processes and, through your browser, by websites. Each one needs real authentication and origin validation, and it needs prompt updates when security advisories land.